**Any naming conventions for Claude API tools? And do individual parameters need descriptions?**

Pick clear, descriptive names that say what the tool does. `get_weather`, `search_database` and `send_email` are good models to follow.

Parameters do need descriptions. The tool's own `description` field isn't the only one to fill in: every property inside `input_schema`, the JSON Schema for the tool's inputs, should carry its own. In a `get_weather` tool, the `location` property could look like this:

```json
"location": {
  "type": "string",
  "description": "City and state, e.g., San Francisco, CA"
}
```

That description states both what the value is and the format it takes. Do the same for optional properties, such as a `unit` property described as "Temperature unit".